"Can I just ask what wallets and balances we have on file, instead of clicking through screens?" a treasury analyst wonders. Her team keeps its crypto books in Breezing, the crypto accounting software, and she would like to look things up from a conversation with Claude.

The Breezing connector in the Claude marketplace makes this possible because it gives Claude the same Public API that her team uses behind the Breezing dashboard. Through that interface, Claude can list eight kinds of records: companies, wallets, transactions, balances, contacts, rules, reports and tasks. Once she has added the connector and pasted a Breezing API key on the authorization page, she can ask Claude for any of these lists. The key is scoped to the companies chosen for it, with read or write permission set per company.